A backend developer at a freight company wants his Go program to push the day's shipping manifest to Anthropic's API, then print an inventory of everything already stored there.

Two methods of the beta Files API in the Anthropic Go SDK do this. `client.Beta.Files.Upload` sends POST /v1/files with an `anthropic.BetaFileUploadParams` value and returns `*anthropic.BetaFileMetadata` for the new file. `client.Beta.Files.List` sends GET /v1/files with an `anthropic.BetaFileListParams` value. Its result is `*pagination.PageCursor[anthropic.BetaFileMetadata]`, a page of the same metadata type, not a plain slice.

```go
// uploadParams is an anthropic.BetaFileUploadParams
meta, err := client.Beta.Files.Upload(ctx, uploadParams)
if err != nil {
	return err
}

// listParams is an anthropic.BetaFileListParams
page, err := client.Beta.Files.List(ctx, listParams)
```

Neither call has a file ID argument: both take only the context and their params value, and both address the collection path /v1/files.